**Passing thinking back so the cache holds**

Returning thinking blocks exactly as received, to a model that can read them, keeps a Claude API prompt cache whole. Trouble starts when the API discards a block for that request, as happens with a block that the receiving model can't read or after a `drop_block` from the history-editing check. Messages from that point on no longer match their cached version; tools and system content still do. Unlike tool, system prompt or effort changes, dropped thinking blocks have no workaround that saves the affected part of the messages cache.